**Adding a colleague in the MakeBox MCP workspace**

An owner of a MakeBox MCP workspace may want to know how to add a colleague, how to allocate a paid seat and how to assign module permissions. AI CRM by MakeBox, a Claude marketplace plugin for working with an authorized CRM (customer relationship management) location, includes a component that explains those three owner tasks. Its name is `ai-crm-team`.